The math-proof plugin for Claude Code ships three sub-agents for its siege skill: `math-proof-judge`, `math-proof-worker` and `math-proof-worker-deep`. A session's agent list normally shows them under plugin-scoped names, which prefix the plugin's name:

```
math-proof:math-proof-judge
math-proof:math-proof-worker
math-proof:math-proof-worker-deep
```

The judge writes questions and keeps a ledger of claims that are proved, refuted or open. The two worker types answer those questions, with the deep worker serving the later rounds of a run.